**We run Claude Tag in a self-hosted environment and would like to reuse containers between sessions. Any memory risk in that?**

Yes, and Anthropic strongly recommends against it. In a self-hosted environment, Claude Tag sessions run on your organization's own runners. Shared containers leave behind session transcripts and Claude Tag memory (the notes Claude keeps for channels and workspaces), including memory from private channels and group DMs. A later session on the same container or disk can read those leftovers and can also change them.

To prevent this risk, Anthropic strongly recommends one fresh container or VM per session. Note that the exposure covers the disk as well as the container: a later session on the same disk can reach what an earlier one left behind.